Two requests can sound alike yet belong in different places in the Claude apps. "Format my weekly report this way" concerns a single type of task, so in the unified experience (chat and Cowork sharing one conversation) those steps go into a skill, which Claude follows whenever the report comes up. "Use this tone with me" should hold no matter what you're working on, so a skill is the wrong home for it. Preferences that apply everywhere go in **Instructions for Claude**, found under **Settings > Your Claude**.